**Q: Does a Claude Code subagent know my git state? Which branch does it see if it's in a worktree?**

A non-fork subagent receives a git status snapshot that Claude Code reads from your repository when the subagent starts. If the subagent runs in its own worktree of that repository, the snapshot describes the worktree: its branch, status, and recent commits.

The snapshot is missing in three cases. It is absent outside a Git repository, and it is absent whenever the snapshot has been turned off (the related setting is `includeGitInstructions`). The built-in Explore and Plan agents skip it regardless, which keeps their research fast and inexpensive.